A principal investigator is planning a rotation project. The student will work out which cells make up each spot in a set of tissue sections, and the PI wants the job broken into stages that can be checked one at a time.

The DestVI workflow in the scvi-tools skill of Anthropic's bio-research plugin has six steps. DestVI is the scvi-tools deconvolution method, which estimates cell type proportions per spot from a single-cell reference.

1. Load the spatial data.
2. Load the single-cell reference.
3. Prepare the data by subsetting both datasets to their common genes.
4. Train the reference model, CondSCVI.
5. Train DestVI.
6. Get the cell type proportions.

The order follows from the dependencies. DestVI requires gene overlap between the two datasets, so step 3 comes before any training. DestVI is built from the trained CondSCVI model, so step 4 comes before step 5.